**Troubleshooting: Claude ignores the intended tool or calls the wrong one**

*Setting.* A Claude Messages API request supplies two tools, `print_sentiment_scores` and `calculator`, sets `tool_choice={"type": "auto"}`, and sends a raw tweet without a well-written prompt. Every tweet is meant to be scored for sentiment. The Claude Cookbook "Tool choice" notebook (published May 15, 2024) built this setup on purpose to show how it fails.

*Symptom 1: no tool call.* Given "Holy cow, I just made the most incredible meal!", `claude-haiku-5-5` replied with friendly text asking what the person had cooked. The response's `stop_reason` was `'end_turn'`, and `print_sentiment_scores` was never called.

*Symptom 2: a different tool.* Given "I love my cats! I had four and just adopted 2 more! Guess how many I have now?", the same model called `calculator` with `num1=4` and `num2=2`. Here `stop_reason` was `'tool_use'`, and the content held a `ToolUseBlock` (type `'tool_use'`) carrying an id, the tool's name and its input. That stop reason shows that a tool was requested, and the block's `name` shows which one.

*Cause.* Under `auto`, Claude decides for itself whether to call a tool and which one, and nothing in the request asked for sentiment analysis.

*Fix.* When one tool should always run, force it by name:

```python
tool_choice={"type": "tool", "name": "print_sentiment_scores"}
```

*If the fix returns a 400.* Claude Haiku 5.5 accepts forced `tool_choice`, but Claude Opus 5.5, Claude Sonnet 5.5 and Claude Fable 5.1 reject it with a 400. On those three models, keep `{"type": "auto"}` and give an explicit instruction naming the tool, add `"strict": true` to the tool definition, or use structured outputs (`output_config.format`).